**Decision guide: agent hook or async hook in Claude Code?**

Hooks are handlers that Claude Code runs automatically at lifecycle events. Two options come up when a check is more than a quick one-liner, and they solve opposite problems.

**Pick an agent hook (`type: "agent"`) when the outcome must gate Claude and requires investigation.** Where a prompt hook gets a single LLM call, an agent hook launches a subagent that works over several turns, reading files and searching code to verify a condition. It can attach to the events that prompt-based hooks support, apart from `PermissionRequest`. Weigh its status first: the feature is experimental, future releases may alter its behavior and configuration, and command hooks are the recommended route for production workflows.

**Pick an async hook (`"async": true`) when the work is slow and Claude shouldn't wait.** On most events, a hook holds up Claude's execution until it completes. Deployments, test suites, and external API calls are the kind of long-running jobs that suit background execution, where Claude continues working in the meantime.

Two limits settle most cases:

| Question | Consequence |
| :- | :- |
| Does the hook need to block or steer Claude? | Async won't do. Fields such as `decision`, `permissionDecision`, and `continue` have no effect, since the action they would govern has already completed. |
| Is the hook a prompt or agent hook? | It can't run in the background. Only `type: "command"` hooks accept the `async` field. |

A gate on `PermissionRequest` fits neither option. To deny an approval from a hook, use a synchronous command hook that returns `hookSpecificOutput.decision.behavior: "deny"`.